Wilhelmina wrote a validation rule that accepts a project record only if its identifier begins with `claude_proj_`. One morning the pipeline rejects several records whose identifiers begin with `chan_`, and she considers treating the prefix as a type label and branching on it.

Neither approach suits the Compliance API's List projects endpoint, `GET /v1/compliance/apps/projects`. The project `id` it returns is opaque, and more than one prefix is in use, with `claude_proj_` and `chan_` both appearing. Identifiers should be compared as whole strings, with no splitting or prefix matching.

To learn a project's kind, she reads the boolean `is_coordinated` field on the same record: true means the project's conversations are remote sessions, and false means they are chats. She drops the prefix check, stores `id` as plain text, and branches on `is_coordinated`.